# Architecture Decision Record: Treat Refusal as a Normal Outcome of the Form Filler

**Context.** Our service fills web forms through structured outputs (JSON constrained by a schema) and sometimes runs a server tool first. The requested model is later than Claude 5.5. We enabled server-side fallback, a Claude API beta (header `server-side-fallback-2026-07-01`) that retries refused requests on another model, and considered deleting our refusal branch.

**Decision.** The branch stays, and success is judged by `stop_reason`.

**Reasons.**

1. A fallback model can run and also decline. The response then shows a `message` entry per declining model and a `fallback_message` entry in `usage.iterations`, the same pattern as a success. It carries one `fallback` block for each handover, with `stop_reason` set to `refusal`.
2. Acceptance of our schema says nothing about the fallback model. If the schema uses a keyword that JSON Schema doesn't define, or exceeds that model's limits (Claude 5.5 and earlier models are stricter), the API can't enforce it there. The request isn't rejected in advance, and the refusal comes back with no further attempt, streamed or not.
3. A refusal after output that broke the schema can also end fallback in either mode.

**Retry rules for reason 3.** A fallback credit token is a token that a refusal can carry for our own retry.

* The mismatched output was a tool call: no token exists, so there is nothing to redeem.
* The mismatched output was JSON: redemption may return a 400 error.
* After that 400 with no server tool run: send again and omit the token.
* After that 400 with a server tool run: surface the error to the caller, since another try repeats the tool and its charge.

**Consequence.** The service records whether a server tool ran on each turn.